**An archived workspace can't join a telemetry destination's list**

Archiving a workspace affects whether it can be newly listed on a Claude API telemetry destination. If the workspace was archived and does not already appear on the destination's workspace list, there is no adding it: the list accepts no new entry for it. Anyone choosing a `workspace_id` (an ID of the form `wrkspc_...`) should keep this in mind when calling the Add a Telemetry Destination Workspace endpoint, which is where this rule applies.